**Q: I've clicked all through the settings inside the Claude window and can't find where to add a local MCP server. Where is it hiding?**

You are looking in the wrong settings. Local Model Context Protocol (MCP) servers are configured from Claude Desktop's own configuration window, which is separate from your Claude account settings.

1. Click the Claude menu in your system's menu bar (the top menu bar on macOS), not the settings within the Claude window.
2. Select "Settings...".
3. Open the "Developer" tab in the left sidebar.
4. Click "Edit Config".

That button opens your existing configuration file, `claude_desktop_config.json`, or creates a new one if none exists yet.